**We'd love people to experiment with Claude skills and pass them to teammates, but I don't want anyone pushing things to the entire company. Is there a middle ground?**

The "Guided creation" governance posture fits that. Users can create personal skills and share skills, along with their own plugins, with peers. Peer-to-org sharing is disabled. Champions, the enthusiastic adopters who drive adoption in each department, review what people build and promote the best skills to team plugins, the installable bundles distributed to a team. In Claude's Organization settings > Plugins & skills (Policy tab), use:

- Skills: On
- User-created skills: On
- Skill sharing: On
- Publishing: Off

Publishing Off is what keeps users from publishing to the org library.